**What's the "Enforce verdicts" option I saw in Claude's inference hooks announcement?**

"Enforce verdicts" is an option in the Inference hooks settings. Anthropic's August 5, 2026 announcement of the beta showed the settings with Enforce verdicts turned on and prompts being sent to the organization's endpoint first. The verdicts in question are the allow or deny decisions from the organization's AI security server. With inference hooks, each governed prompt in claude.ai, Cowork, and Claude Code is held for that verdict before it reaches Claude. Setting up the feature, which was released in beta for Enterprise organizations, requires the Owner or Primary Owner role.